Marisol runs faculty workshops at a community college. She has used the AI Fluency Framework in her own work for a while, and her dean has now asked her to teach it to first-year students. Knowing the framework herself has not told her how to structure a class around it.

Claude Academy offers a course on teaching AI Fluency for people in her position. Its first lesson, "Welcome & approaches to teaching AI Fluency", takes 30 minutes and is aimed at educators who have already been working with the AI Fluency Framework and are ready to teach it to others. The lesson's video covers the course structure and introduces four teaching approaches. By the end, Marisol should be able to select and adapt an approach for her students and design learning experiences using linear, non-linear, focused or loop-based approaches.